The Compliance API and Access Transparency are both prerequisites for attaching a customer-managed encryption key (CMEK) to a workspace on Claude Platform on AWS. The Compliance API has to be on. Access Transparency requires approval of your organization, and that approval comes from Anthropic. If either condition is unmet, Anthropic can refuse to attach the key.